A newly promoted engineering manager inherits a codebase that everyone complains about, yet nobody can say which shortcuts from past years hurt most or which to fix first. She wants an orderly method instead of a shouting match in planning meetings.

Anthropic's Engineering plugin includes a skill for this job, named `tech-debt`. It lives in the GitHub repository anthropics/knowledge-work-plugins, in the file `engineering/skills/tech-debt/SKILL.md`, and it states its purpose in one line: "Systematically identify, categorize, and prioritize technical debt." Those three verbs match her problem: find the items, sort them by type, and rank them.

The plugin is primarily designed for Cowork, Anthropic's agentic desktop application, and it also works in Claude Code. She installs it with two commands:

```bash
claude plugin marketplace add anthropics/knowledge-work-plugins
claude plugin install engineering@knowledge-work-plugins
```